Marcus, a freelance web developer, is drafting a public bug report about Claude Code's memory use. Wanting to be thorough, he drags in both files that the `/heapdump` memory command produced, including the big one ending in `.heapsnapshot`.

He should remove that file before posting. The `.heapsnapshot` file, a JavaScript heap snapshot, must not be shared or attached to a public issue, because it includes names from his data, such as file names. That holds even on Claude Code v2.1.359 or later, where the snapshot omits message text by default.

Two cases expose more. If he ran `/heapdump --with-text`, or if his Claude Code version is earlier than v2.1.359, the snapshot also contains his full conversation and credentials. The file to attach is the other one, ending in `-diagnostics.json`, which has no conversation content or credentials.